A developer at a vineyard tour company is designing log tables for conversations with Claude and keeps discovering new fields by printing payloads one at a time. The payloads reach an AI security server, the allow-or-deny service behind Inference hooks (Claude Enterprise organizations only).

Each entry in `messages` has a `content` array, and four block types are documented, told apart by `type`:

| Block `type` | Fields |
| --- | --- |
| `text` | `text` |
| `tool_use` | `id`, `tool_name`, `input`, and `tool_info` on tool call frames only |
| `tool_result` | `content`, `is_error`, `tool_name`, `tool_use_id` |
| `attachment` | `file_name`, `media_type`, `size_bytes`, `text` |

A tool call frame is the request sent before Claude's tool calls run, in organizations with **Validate tool calls** on. A result's `tool_use_id` points back to the matching call's `id`. The design also needs a catch-all path, since an unrecognized block `type` must not cause a rejected request.